`ask-caisey.md`, a rules file in the Claude for Financial Advisors plugin, tells Claude that the subject must be the only client detail in a question to CAISey, CAIS's assistant. The subject is the household, the person or the account, named as it was handed to Claude. Nothing from the meeting, the CRM or the advisor's notes goes into the question, and neither do circumstances, ages or reasons.